**Q: We run an agent loop on Claude Sonnet 5.5 with `between_tools`, so there's no up-front thinking. We still see `thinking` blocks between tool calls. Can we strip them from the history? They're only summaries.**

Keep them, and don't edit them. With `thinking: {"type": "between_tools"}`, Claude Sonnet 5.5 still writes notes between tool calls, and any note longer than a sentence or two is returned as a `thinking` block. What you can read in the block is a summary, but sending the block back gives the model the complete note it originally wrote.

When you build the next Claude API request, include those blocks exactly as you received them, together with the rest of the assistant turn.